A research software engineer is writing an onboarding guide for new lab members who will look up scientific datasets through Claude. He needs an exact inventory of what the add-on exposes, so the guide names only things that exist.

The add-on is the Synapse.org plugin in the Claude marketplace, which offers search and metadata tools for Synapse scientific data. Its listing names five tools:

```
get_entity
get_entity_annotations
get_entity_provenance
get_entity_children
search_synapse
```

Four of the names begin with `get_entity`, and the fifth is `search_synapse`. The listing describes what the plugin does overall: searching Synapse for genomics, imaging and clinical data, navigating project hierarchies, and getting detailed metadata and provenance before a download. He copies the five names into the guide exactly as written and links to claude.com/marketplace/plugins/synapse-org, where lab members can select "Add to Claude".